A firm quote is never issued from written specs alone in Anthropic's Claude for Manufacturing plugin: without a drawing, the most a plant gets is a budgetary estimate. Two other inputs avoid modeling from nothing. When the customer sends a 3D model as a STEP file, it is read, not reconstructed. When the job resembles a part already in production, that part's model is the starting point, with work done in a newly saved document that leaves the original unchanged. These rules govern the plugin's quoting chain.